**Q: I've run sales follow-ups for years, but I heard the Small Business plugin says to send a lapsed customer one win-back message and quit if they don't answer. True?**

That is correct. The review-reputation skill in Anthropic's Small Business plugin states the rule as "Stop after one." It gives two reasons. A second and third win-back attempt to someone who has not replied damages the brand. For email there is a further cost: the repeated attempts damage deliverability for everyone else. The skill's advice is to send one good message and then leave the person alone. That single message is meant to be specific to the customer, referencing something real such as what they bought.